**Lab notebook: three context levers, two job lengths, Claude Sonnet 5**

*Setup.* On August 19, 2026, Anthropic ran an issue-triage agent on Claude Sonnet 5 with prompt caching and input trimming (image resizing and tool search) already on. It then added one lever per setting, three runs each. A change under 10% counts as no change.

*Entry 1, 20-issue job, baseline $0.42 USD a run.*

- Context editing, which cleared at least 2,000 tokens once the prompt exceeded 20,000 and kept the three latest tool uses, made the run 73% more expensive.
- Compaction had a trigger of 50,000 input tokens. It ran a single time, near the end of each run, for 7% less cost, which is inside the no-change band.
- The prune had nothing to act on. No search result was longer than its 2,000-character threshold, so it rewrote nothing.

*Entry 2, long variant, baseline $1.09 USD a run.* The settings were raised here.

- Context editing cleared at least 40,000 tokens once the prompt exceeded 50,000, again keeping three tool uses. It cost 4% more, counted as no change.
- Compaction, now triggered at 80,000 input tokens, cost 32% less.
- The prune cost 39% less, the largest cut.

*Entry 3, cache reads on the long variant.* With no lever, 95% of prompt tokens came from the cache. Context editing and the prune each brought that share to 85%. For the prune, the share was 89% on the first request after a task boundary and 81% on the others.

*Observation.* Two levers with the same 85% share ended with very different costs. Job length and lever settings both changed between entries 1 and 2, so differences between them reflect both.